# Questions about project state after a failed tagging request

An error from the Claude Admin API for project tags (beta) doesn't always tell you what a project now looks like. These answers cover the uncertain cases.

**My `POST` returned `503`. Was the tag set?**
Possibly. The change might already be in place. Send the request again, because a repeat leaves the same result.

**Is a `429` handled the same way?**
You also resend, but only after waiting the number of seconds given in the `retry-after` header.

**My hand-built retry got a `404`. Why?**
Compare its headers with the original's. The beta header `ce-project-tags-2026-10-09` has to accompany every request, and leaving it off produces a `404`.

**A request with several tags failed with an `error_code`. Which tag was wrong?**
The error doesn't say. Send the tags individually until one is rejected. This test changes real data: every request that the API accepts takes effect, so the project can end up holding only some of the tags you intended.

**Can I confirm the outcome by looking at a report?**
Not immediately. After a recent change, a report can still show the previous value or no value, so look again later.

**The change isn't recent, and the report still looks wrong. What else could it be?**
Check whether the usage happened before the tag was set, whether the usage has no project at all, and whether the project was upgraded.